At a small game studio, Oksana has a script that turns down Claude's attempts to publish builds. She wants Claude to learn why the request was refused, and for a release to the live store she wants Claude to halt altogether.

Claude Code's `PermissionRequest` hook, which answers permission requests on the user's behalf, has two `decision` fields for this, and both apply only when `behavior` is `"deny"`. The `message` field tells Claude why the permission was denied. The `interrupt` field, when `true`, stops Claude.

```json
{
  "hookSpecificOutput": {
    "hookEventName": "PermissionRequest",
    "decision": {
      "behavior": "deny",
      "message": "Store releases are done by the build lead.",
      "interrupt": true
    }
  }
}
```

For ordinary refusals, Oksana sends `message` alone. For the live store she adds `interrupt: true`. Neither field belongs in an `"allow"` decision.